A release engineer hosts his company's Claude Desktop plugin catalog as a `marketplace.json` file on a web server, listed as a `url` marketplace, and has its plugins install automatically. After a colleague edited the file, the app refused it.

The cause is the pinned digest. Claude Desktop v1.32352.0 (2026-08-17) added the string subfield `allowedPluginMarketplaces[].manifestSha256`, then in beta. It holds the SHA-256 of the exact hosted `marketplace.json` that a `url` marketplace may serve, and a served manifest with any other digest is refused. The edit changed the file, so its digest no longer matched.

Dropping the field is not an option for him, because it is required when `installationPreference` is `auto_install` or `required`. He computes the SHA-256 of the edited manifest and puts that value in `manifestSha256` in the managed configuration.